**Replacing a key, OAuth credentials, or URL on a custom connector**

Suppose a remote MCP server connected to Claude moves to a new URL or needs a different API key in its request header. The way to update the custom connector is to remove it and add it back with the new information, and members who were signed in have to connect again afterward. Editing in place isn't possible for authentication settings, the category that includes request headers and OAuth credentials.